A real estate agent asks an AI agent for an open-house flyer, and the result is nearly right. One line of the address sits too low, and he would rather nudge it himself than describe the change in another prompt. He wants to know whether he can touch the design by hand.

With CoDesign, a design-engine plugin in the Claude marketplace, the listing says he can: "Every design opens in a built-in editor for manual fixes." The claim covers every design, and the editor is built in. This fits the plugin's stated purpose, which is to give agents like Claude Code, Codex and PI genuine, editable designs in place of flat images. For the flyer, he opens the design in that editor and corrects the address line manually.